# Decision guide: retry, compact or start over when Claude Code's auto mode can't classify an action

Auto mode in Claude Code asks a classifier model for a decision on an action. When no decision comes back, the action is not approved automatically, and the wording of the message tells you which of these four responses fits.

| The message contains | What went wrong | Your move |
| :- | :- | :- |
| `is temporarily unavailable, so auto mode cannot determine the safety of <tool> right now` | The classifier model was unavailable | Wait a moment and try again |
| `Auto mode could not evaluate this action and is blocking it for safety — run with --debug for details` | The classifier's response couldn't be parsed | Retry, which usually succeeds on the next attempt |
| `a safety check separate from auto mode blocked this request because of earlier conversation content` | Content already in the conversation triggered an API safety filter on the classifier request | Don't retry; change permission mode or start fresh |
| `Auto mode classifier transcript exceeded context window` | The conversation is too long for the classifier request, and Claude Code can't compact it on its own | In an interactive session, answer the prompt and run `/compact` |

The second and third messages open with the same words, so read to the end. For an unparseable response, running `claude --debug` and repeating the action writes details to the debug log. A safety-check block says nothing about the action itself, and the same conversation content will trigger the filter again. In an interactive session, switch to another permission mode and approve the action when prompted, or begin a new conversation that leaves out the triggering content.

With the fourth message, an interactive session falls back to a normal permission prompt for that action. Running `/compact` lets later actions fit the classifier window again.